Midway through a call, a global macro-equity manager wonders how exposed he is to one group of European stocks. Getting the figure usually means asking someone to pull it from the risk system.

According to Anthropic's guide "The AI Investment Firm," portfolio managers and deal partners can put questions like this to Claude in plain English inside Claude Enterprise. The guide's examples are "What's my beta-adjusted net in European cyclicals?" and "Which portfolio companies are behind plan this quarter?" Claude draws its answer from context in the firm's position, portfolio and risk systems, which it reaches through connectors, the links between Claude and those systems. The work happens inside a project scoped to that team. He would type his question in his team's project, and the answer would come from those connected systems.